**I'm wiring up Zoom co-browsing with help from the Zoom plugin for Claude. I assumed the cobrowse skill has a separate reference for the `.env` variable names and where each value comes from. Is that right?**

That's right. The `zoom-cobrowse-sdk` skill, part of the partner-built Zoom plugin in the anthropics/knowledge-work-plugins GitHub repository, has an Environment Variables heading in its `SKILL.md` that sends you to `references/environment-variables.md`. According to the skill, that file gives standardized `.env` keys and tells you where to find the value for each one.

The skill itself is a background reference for Zoom Cobrowse SDK, which supports collaborative browsing on the web. The link is relative, so it resolves under the skill's folder:

```
partner-built/zoom-plugin/skills/cobrowse-sdk/references/environment-variables.md
```